**Q: What exactly are the Claude for Financial Services Skills, and what do they cover?**

They are six specialized Skills that give Claude targeted capabilities for common financial analysis, research, and document creation tasks:

1. Comps analysis with public/private peers
2. Discounted Cash Flow (DCF) modeling
3. Initiating coverage research
4. Strip profile/business overview creation
5. Due diligence data pack creation
6. Earnings analysis

A comps table, a DCF model, and an earnings update each follow a structure that a finance team already expects. The Skills carry that structure, so your effort goes to the judgment calls instead of rebuilding the format. They are in research preview and available exclusively to Claude for Financial Services users who sign up on the waitlist.